Three teams moving to Claude Fable 5.2 can face three different amounts of thinking and tool choice work. The team on Claude Opus 5.5 sees no change, and the same holds from Claude Opus 5.6, Claude Fable 5.1, or Claude Mythos 5.1. The team on Claude Mythos 5 or Claude Fable 5 must stop forcing tool calls, but its thinking was already always adaptive. The team on Claude Opus 5 or an earlier Opus model hits both breaking rules: forced tool use isn't supported, and adaptive thinking is always on.